**Long sessions: async tools plus compaction on demand?**

*Our agent runs for hours and relies on compaction on demand. I'd like to let slow tools report back later. Do these combine? We also use the `thread` field.*

Compaction on demand is a blocker. Async tools, the Messages API feature where a slow custom tool call gets a `tool_result` with `status: "running"` and its outcome afterwards, aren't available with compaction on demand. They aren't available with batch processing either.

The `thread` field falls in a different group, where the feature has limits when used with async tools. That group also includes server tools, the MCP connector, programmatic tool calling and server-side fallback. Look up the limits of each one that your agent uses before you build the loop.